**Q: Outside HTTP calls and debug output from an Email Agent Demo action. How?**

Both come from `ActionContext`, the object that Anthropic's Email Agent Demo passes to an action's handler. For external APIs, call `context.fetch(url)` and await the response. For logging, call `context.log(message, level)`, where the level is `"info"`, `"warn"` or `"error"`. What you log is visible in the server logs. The warning level is spelled `"warn"` here, which differs from the `"warning"` type that `context.notify` uses for notifications.

```typescript
const response = await context.fetch("https://api.example.com/data");
const data = await response.json();

context.log("Info message", "info");
context.log("Warning message", "warn");
context.log("Error message", "error");
```